The first message of a Claude message thread rebuilt after threshold compaction (beta `compact-2026-01-12`) has role `assistant` and contains exactly one thing, the `compaction` block with the summary. Other blocks that came in the same response, such as those from server tools, are left out, as is every earlier message. The summary spans the whole conversation, including the new messages of the request that reached the trigger, so `tool_result` blocks sent in that request do not need to be sent again.